To make a file available in the container's input directory through the Claude Messages API, add a content block for it to a message and identify the file by its `file_id`. A `cache_control` field on the block is optional. The block stands for a file that is to be uploaded to the container, and its `type` is `container_upload`.

```json
{
  "role": "user",
  "content": [
    {"type": "container_upload", "file_id": "FILE_ID"}
  ]
}
```